**Creating, reading and editing external storage from Python**

An organization's external storage entries live under the path /v1/organizations/external_storage. A POST there makes a new entry, and a GET there lists entries as `SyncPageCursor[BetaExternalStorage]`. Appending /{external_storage_id} addresses one entry: GET reads it and POST changes it. Making, reading and changing an entry each yield `BetaExternalStorage`. In the Anthropic Python SDK these requests are the `create`, `list`, `retrieve` and `update` methods of the beta resource `client.beta.organization.external_storage`.

```python
# client: an Anthropic Python SDK client; params: request parameters
entry = client.beta.organization.external_storage.retrieve(external_storage_id)
entry = client.beta.organization.external_storage.update(external_storage_id, **params)
```